**Where's the finish date on a Claude Academy enrollment? And if that date is null, the person hasn't finished the course, correct?**

Not correct. The date lives at `status.completed_at` in the enrollment that the Admin API returns, and the field exists only when `status.type` is `completed`. An unfinished enrollment omits it entirely instead of setting it to `null`. When you do see `null`, the member completed the course but the date isn't known. Decide completion from `status.type` and treat the date as extra detail. A Python example on a parsed enrollment:

```python
status = enrollment["status"]
if status["type"] == "completed":
    finished_on = status["completed_at"]  # None if the date isn't known
```